**Q: When Claude uses Anthropic's k12-lesson-differentiation skill, does it write the teacher plan first and then derive the worksheets from it?**

No. The k12-lesson-differentiation skill, in the GitHub repository anthropics/k12-teacher-skills, has Claude write a file called `differentiation.json` before any document exists. That happens at Step 5a of the skill, and it happens on every output path, whether the final documents are Word files, Claude Docs or Design pages. The file is the common baseline for all four outputs: the teacher plan and the three tier documents, which adapt a lesson for students below, at and above proficiency level. The plan is one of the four documents made from that file, not the origin of the other three.